`ephemeral = true` is the setting to put on any Terraform variable that supplies a write-only argument of the Anthropic Terraform provider (beta). A write-only argument is sent to the API and never stored in state or plans. The secret arguments of `anthropic_beta_vault_credential`, such as `token_wo` and `secret_value_wo`, are of this kind, so a variable that feeds one is declared like this:

```hcl
variable "mcp_token" {
  ephemeral = true
}
```